**My shell tool sometimes returns long output. It comes from my machine, not from Claude, so does it affect the token budget I set for the task?**

It does. A Claude task budget (beta, header `task-budgets-2026-03-13`, on supported models such as `claude-opus-5-6`) is charged for content Claude hasn't seen before, and a fresh `tool_result` is exactly that, even though your client supplies it.

In Anthropic's repository-audit example, the `npm audit` result was 2,800 tokens and the later grep result was 1,200 tokens. Both were deducted from the 100,000-token budget, making up 4,000 of the 19,000 tokens spent. A result is charged when it first arrives, and resending it in later requests of the loop doesn't charge it again.